**When an environment variable seems to be ignored by the Anthropic Java SDK**

Suppose you export `ANTHROPIC_BASE_URL`, yet your Java application keeps sending Claude API requests to a different address. Check whether the system property for the same setting, `anthropic.baseUrl`, is also defined, because the Anthropic Java SDK ranks it above the variable. The same ordering applies to credentials. A value in `ANTHROPIC_API_KEY` loses to `anthropic.apiKey`, and a value in `ANTHROPIC_AUTH_TOKEN` loses to `anthropic.authToken`.